The `action` parameter on Zoom's DELETE request for meeting recordings decides how they are removed, according to the Zoom plugin's Recording Download Pipeline guide. With `trash`, recordings move to trash and stay recoverable for 30 days. With `delete`, they are removed permanently. The guide's example sends `trash` and leaves the permanent option commented out.

```javascript
params: { action: 'trash' },  // Move to trash (recoverable for 30 days)
// params: { action: 'delete' }, // Permanent delete
```